"Is this a thin cheat sheet or something substantial?" Hannah, an engineering manager, asks before recommending a plugin-building aid to her team of Claude Code users.

The README of plugin-dev, the Plugin Development Toolkit, gives its own count of what the plugin contains:

- About 11,065 words across 7 core SKILL.md files, the main document of each skill
- About 10,000+ words of reference docs with detailed guides
- 12+ working examples: hook scripts, MCP (Model Context Protocol) configs, plugin layouts and settings files
- 6 utility scripts for validation, testing and parsing

The word counts are approximate figures from the README. Hannah's team would not have all of it loaded at once, because a core SKILL.md loads when its skill is triggered, and references and examples load only as needed.